**Attached a memory store, and now my container-per-session jobs fail**

*My spawn script starts one container per Claude Managed Agents self-hosted session and passes in the work, environment and session IDs. That was fine until I added a memory store. What else does the container need?*

Forward `ANTHROPIC_WORK_SECRET` as well. It holds the per-session `secret`, and the SDK worker's `handle_item()` (`handleItem()` in TypeScript, `HandleItem()` in Go) falls back to that variable. When the secret doesn't reach the worker for a session with memory stores, the worker logs `the work item carried no sessions token` (Go: `ErrSessionMemoryNoToken`) and fails the work item. The same message can also mean that memory on self-hosted environments isn't enabled for your organization.